**Note to a new teammate: write the rubric for the reader who scores it**

You asked why I rewrote your rubric for our Claude Managed Agents outcome (beta, header `managed-agents-2026-04-01`). The reader who scores it is the grader, which the harness sets up automatically when an outcome is defined. It evaluates the artifact in its own context window so that the main agent's implementation choices cannot influence it.

Because the grader scores every criterion independently, a line like "The data looks good" yields noisy evaluations. An explicit, gradeable line like "The CSV contains a price column with numeric values" gives it something definite to check. The scoring matters beyond the verdict: the grader's explanation of which criteria passed or failed, or its confirmation that the rubric is satisfied, is handed to the agent for the next iteration.

Here is the revised flow in the Python SDK. `RUBRIC` holds the rewritten markdown, and `agent` and `environment` already exist because they are created separately.

```python
from pathlib import Path

from anthropic import Anthropic

client = Anthropic()

Path("/tmp/rubric.md").write_text(RUBRIC)
rubric = client.files.upload(file=Path("/tmp/rubric.md"))

session = client.beta.sessions.create(
    agent=agent.id,
    environment_id=environment.id,
    title="Price list export",
)

client.beta.sessions.events.send(
    session_id=session.id,
    events=[
        {
            "type": "user.define_outcome",
            "description": "Build a product price list in .csv",
            "rubric": {"type": "file", "file_id": rubric.id},
            "max_iterations": 5,
        }
    ],
)
```

The markdown is written to disk first, then sent to the Files API by `client.files.upload`. The `rubric.id` that comes back is the value that `file_id` expects in the `user.define_outcome` event.